Omar, a customer success lead, finds his prototype agent too wordy, and he is tired of retyping the same test request on each run. Both problems have a setting in his breakout's Python `config.py` in the Agent SDK workshop (anthropics/agent-sdk-workshop).

`SYSTEM_PROMPT` holds the main agent's instructions. It is where most iteration happens, so it is the place to ask for shorter replies. `DEFAULT_TASK` is the task shown when you press Enter at the prompt, which makes it a home for Omar's repeated request.

```python
SYSTEM_PROMPT = "You assist a support team. Keep replies brief."
DEFAULT_TASK = "List the open tickets and summarize them."
```

Neither setting has one fixed default. The defaults of both vary, so Omar reads the existing values in his own `config.py` before changing them.